`/author-commerce-evals`, in the commerce-builder Claude Code plugin, lists twelve case rows for each role, written with the user against real ids from their catalog or listings. The first ten are the floor, and rows 11 and 12 follow once those pass. For a shopping agent, row 11 checks that a constraint stated on turn one still holds, or is superseded, on turn three; row 12 is a plan under a stated budget where the sum is computed and a miss is said. For a merchant agent, they are a turn-one target staged on turn three and a multi-listing change within the item cap using one round of reads.